Forty turns into an interactive detective story, the player reaches act two, and the narrator needs new rules: darker tone, and a suspect who may now lie. The developer rewrites the instructions at the top of the prompt, and the cached story so far stops being reused.

Mid-conversation system messages, launched on May 28, 2026, addressed this. On Claude Opus 4.8, a developer could send a message with `role: "system"` inside the `messages` array of a Messages API request, after a user turn, subject to placement rules. The act-two rules go in such a message following the player's latest turn, and the earlier part of the prompt stays as it was. The feature preserved prompt cache hits when instructions changed during a long-running session. No beta header was required.